A certificate authority (CA) that stays unexplained after an audit of a Claude Enterprise MCP tunnel is handled as a compromise. Once an organization suspects a compromise, for that reason or any other, it is responsible for telling Anthropic. The shared responsibility model names who should hear about it: the organization's Anthropic account team.